**Q: I'm new to vector databases and working through the Claude Cookbook's Pinecone example. If the index holds numbers, how do I get the readable product text back from a search?**

The text travels with each vector as metadata. In the Python recipe "Retrieval-augmented generation using Pinecone" (Claude Cookbook, February 18, 2024), the upload step, called an upsert, attaches a dictionary to every embedding with the original product description in a `description` field. The search then passes `include_metadata=True`, and each match comes back with that `metadata` dictionary.

```python
# at upload
metadata_batch = [{"description": description} for description in descriptions_batch]
to_upsert = list(zip(ids_batch, embeds, metadata_batch, strict=False))
index.upsert(vectors=to_upsert)

# at search
results = index.query(vector=question_embed.embeddings, top_k=5, include_metadata=True)
```

The recipe reads the text of a single match as `search_result["metadata"]["description"]`.